**I thought Claude Tag domain rules were hostname-only, all or nothing. Can they be any more precise?**

They can. Each domain entry in a Claude Tag Bundle has a `match` object that determines which requests the entry applies to, and it has five fields: `hosts`, `ports`, `methods`, `path_patterns`, and `condition`. The hostname is only one part of the match.

Two options come up often. A wildcard host matches subdomains, and path patterns limit the entry to some paths. Narrowing has side effects: when an entry allows only some methods or paths on a host, Agent Proxy (Claude Tag's network layer) refuses unmatched requests to that host, and blocking only part of a host is less dependable. The Claude Tag API is a beta for Claude Enterprise organizations only.